A tutoring app on Claude Haiku 5.5 grades essays in the background. When a student types a question just as a grade comes in, Claude sometimes answers the question and never mentions the grade.

The grade is a late result of an async tool call on the Claude API: the application answered the custom grading tool as running and now delivers the outcome in a `tool_result` block. After Claude has ended its turn, the general approach puts a ready result before the user's text in one message. Claude Haiku 5.5, however, disregards a late result more often when the user's text shares that message.

On this model, split the delivery. Send a request whose new `user` message holds the grading result without the question. Once Claude's response arrives, send the student's question in the next request.